**The None network level and artifact reads**

**None** is the level at which a Claude Code cloud environment has no network access. In a cloud session without network access, Claude Code can ask for your approval before its Artifact tool reads an artifact, a live page published to claude.ai. The request is in addition to any prompt your permission mode or rules call for. In auto mode the classifier can give the approval instead of you. A Cowork session differs: there the approval is yours alone.